An amount field in a Claude Enterprise Analytics API response is a decimal string whose unit is cents. The value `"41280.000000"` therefore represents $412.80 USD. Converting takes two steps: parse the string as a decimal, then divide by 100. In Python:

```python
from decimal import Decimal

dollars = Decimal("41280.000000") / 100  # 412.80 USD
```

Avoid binary floating-point parsing when a value might exceed several million dollars.